**Why can't my organization pay for its own Claude API request?** *We pass Claude access on to our customers. A plain call with no billing fields came back `linked_billing_required`.*

That error indicates an organization that is *limited to billing customers*. Anthropic sets this limit on some organizations that pass Claude API access on to their customers. Such an organization must use Linked billing (beta, part of Claude Platform OAuth) to bill every model request to a linked user profile, the record that stands for a customer, and it can't pay for requests itself.

Name the profile in the `anthropic-user-profile-id` header, send the `user-profiles-billing-2026-10-01` beta header, and include:

```json
"billing_policy": {"bill_to": "user_profile"}
```

To ask about the limit, contact Anthropic support or your account team.